**Signing in to an Amazon Bedrock proxy through an identity provider**

*Q: New here. My company reaches Amazon Bedrock through a proxy, and a teammate said I can sign in to Claude Code with our identity provider. What do I type?*

Run this command inside Claude Code:

```
/login
```

Identity provider sign-in for an Amazon Bedrock proxy was added in Claude Code 2.1.336 on December 3, 2026, for organizations managed in Anthropic's Enterprise Admin Console. There is one prerequisite that you can't skip: an admin must first register the `/gateway-sign-in/callback` address. If the sign-in doesn't work for you, ask your admin whether that address has been registered, and run `claude --version` to confirm that your install is 2.1.336 or later.